A photographer's licensing documents are generated by a script, and each one needs a copyright sign before her name. She wants to know how to place a special character like that in the Word file.

The `docx` JavaScript library provides `SymbolRun` for this. It sits among a paragraph's `children` alongside ordinary text runs and takes two values: `char`, the character code, and `font`, the typeface to draw it from. The docx-js.md tutorial in the docx skill of the Resume Generator demo, part of Anthropic's claude-agent-sdk-demos repository, gives two examples:

```javascript
new SymbolRun({ char: "2022", font: "Symbol" }), // Bullet •
new SymbolRun({ char: "00A9", font: "Arial" })   // Copyright ©
```

Code "00A9" in Arial yields the © she needs, and "2022" in the Symbol font yields a bullet character. `SymbolRun` is imported with `require('docx')` like the other classes.